**How exactly do I compute the expected signature for an incoming Zoom webhook? I've done HMAC verification for other providers, so I just need the format.**

Build the string `v0:{timestamp}:{body}`, where the timestamp comes from the `x-zm-request-timestamp` header and the body is the request body. Compute an HMAC-SHA256 of that string keyed with the webhook secret, and take the hex digest. The request is valid when the `x-zm-signature` header equals `v0=` followed by that hash.

The Zoom plugin's `setup-zoom-webhooks` skill in anthropics/knowledge-work-plugins does it this way in Node.js:

```javascript
const payload = `v0:${timestamp}:${body}`;
const hash = crypto.createHmac('sha256', WEBHOOK_SECRET)
  .update(payload).digest('hex');

if (signature !== `v0=${hash}`) {
  return res.status(401).send('Invalid signature');
}
```

Note the two prefixes: the hashed string starts with `v0:`, and the header value starts with `v0=`.